Amara runs the research tooling for a university lab. Her literature-review agent splits its work among helpers, and she wants to know whether it may invent those helpers on the spot or draws on ones the lab has already saved.

In the Anthropic Terraform provider, which is in public beta, the `anthropic_beta_agent` data source reports both for a Claude Managed Agents agent. The block `multiagent.multiagent_20261001.subagents.enabled` has two read-only attributes. The first, `inline_agents`, says whether the agent can define inline agents, which are not saved, when it spawns session threads. The second, `predefined_agents`, is a list of saved agents that this agent can spawn as session threads, each resolved to a specific version.

```hcl
data "anthropic_beta_agent" "review" {
  agent_id = var.agent_id
}

output "subagent_settings" {
  value = data.anthropic_beta_agent.review.multiagent.multiagent_20261001.subagents.enabled
}
```

Amara reads `inline_agents` for her first question and `predefined_agents` for her second.